**I read "only one compaction request at a time" and now I'm nervous. One finished with no block. Am I still locked out?**

You aren't. In Claude's background compaction (beta, header `compact-2026-09-04`), where the summary is requested while the chat goes on, you hold off on a second compaction request only until the first has been swapped in or has failed. A completed response without a compaction block is a failure, so nothing is pending and a new request may start. In Python, clear the pending marker whatever the outcome:

```python
if pending is not None and pending.done():
    summary = pending.result()
    if summary.stop_reason == "compaction":
        history[:sent] = [{"role": "assistant", "content": summary.content}]
    pending = None
```

Here `pending` is the future for the compaction call and `sent` counts the messages it held. Once `pending` is `None`, your size check can trigger another attempt.